Three edits turn the opening request of a message thread (beta, short-term conversation storage on the Claude Messages API) into a follow-up. Drop `system`, and `tools` if present. Replace `history + new_messages`, meaning earlier turns plus the new ones, with the new ones alone. Swap `thread={"type": "create"}` for a pointer to the last response id. Model, token limit and cache setting stay as they were:

```python
reply = client.beta.messages.create(
    model="claude-opus-5-6", max_tokens=16000, cache_control={"type": "ephemeral"},
    messages=new_messages,
    thread={"type": "continue", "previous_message_id": previous_id},
    betas=["message-threads-2026-08-12"],
)
```

The result, shown with the Python SDK, is the continue request.